**Q: is there a way to hook Claude up to our Litmus Edge boxes on the plant floor?**

Yes. Litmus MCP, a plugin on the Claude marketplace at claude.com/marketplace/plugins/litmus-mcp, exists for this purpose. Its listing describes it in one line: "Connect Claude to Litmus Edge industrial devices through your Litmus MCP Server." The important word there is "your." Claude reaches the devices by going through a Litmus MCP Server that you operate yourself on your own network. The plugin serves as the link between Claude and that server, and the server is the route to the Litmus Edge devices.